**Troubleshooting: a fallback credit is rejected in a Managed Agents sandbox**

*Applies to:* Claude Managed Agents (beta, header `managed-agents-2026-04-01`), for code running in a cloud sandbox with `limited` networking.

*Symptom.* Code in the sandbox sends a Messages API request that redeems a fallback credit. The API key is valid, yet the response has status 400 and its message includes this text:

```
cannot be redeemed from a sandbox with restricted network access; retry without it
```

*Cause.* The Claude API refuses the redemption because the request comes from a sandbox with restricted network access. Since the API generates the error, a longer `allowed_hosts` list will not clear it. The same holds for `allowedHosts` in Java and PHP and for `AllowedHosts` in C# and Go.

*Fix.* Make the call from outside the sandbox. A second option is available after this particular 400: send the request again with the credit left out.

*When no retry code is needed.* Claude Code and the Claude Agent SDK handle the second option themselves. After the 400 they retry without the credit, so the developer does not have to write that step.

*When the error never appears.* In best-effort mode the API does not send this 400 at all. A retry that has no appended assistant message then runs at the normal price.

*What to avoid.* Leave the environment on `limited` networking. A sandbox-restriction message may close by pointing to a sandbox with full or unrestricted network access, but `unrestricted` networking lets anything in the sandbox get out.